At the end of a hackathon, a student organizer tries to tear down the test agent her team created, and Terraform refuses to destroy it.

The refusal comes from `deletion_protection`, an argument of the `anthropic_beta_agent` resource in the Anthropic Terraform provider (public beta). It defaults to `true`, so it is active even when nobody wrote it into the file. While it is `true`, Terraform refuses to destroy or replace the Claude Managed Agents agent, an operation that archives the agent.

Removal takes two steps in order. She first sets the argument to `false` and applies that change. Only after that apply can she destroy or replace the agent.

```terraform
resource "anthropic_beta_agent" "example_beta_agent" {
  model               = { id = "claude-opus-5-5" }
  name                = "My First Agent"
  deletion_protection = false
}
```